**Are thinking blocks portable between accounts?**

*A partner team sent us their logged Claude Fable 5.2 transcripts, thinking blocks and all. I planned to continue them with our own account. It's the same model, so the reasoning should carry, shouldn't it?*

Using the same model isn't enough. The Claude API drops Claude Fable 5.2 thinking blocks that were produced by another account, so the continued conversation wouldn't have that earlier reasoning. To keep the blocks in play, replay each stored conversation through the account that originally produced it, or through an account linked to that one. If your partner's account isn't linked to yours, have the replay run from their side. When you store conversations, record which account generated each one so that replays go to the right place.